The `agent`, `environment_id`, and `resources` fields of an `ant apply` deployment file (`ant` CLI 1.30.0 or later) can name dependencies by path:

```yaml
agent: ../agents/reviewer.md
environment_id: ../environments/cloud.yaml
resources:
  - path: ../memory_stores/review-notes.yaml
    access: read_write
```

The `agent` path is sent to the Claude API as `{type: agent, id, version}`. The `environment_id` path is sent as the environment's ID. The `resources` entry attaches a memory store with `read_write` access.